On AWS, the self-hosted Agent Proxy for Claude Code can sign sessions' requests with its own AWS identity. It does this for a credential saved in the organization's settings that uses the proxy's identity, and only for the exact hosts in one secrets file entry's `allowed_hosts`. A second entry of this kind isn't permitted, and the AWS permission limits should be applied before the entry is added. To create it, leave out the entry's `material` field and write `identity: aws_credentials` in its place.